**Q: I assumed Subbly only handles recurring subscriptions. Is that how the Subbly Ecommerce Toolkit plugin describes it?**

Not quite. The Subbly Ecommerce Toolkit plugin, listed in the Claude marketplace, describes Subbly as "a subscription commerce platform for subscription boxes, memberships and one-time products." Subscription boxes and memberships are named first, but one-time products are part of the same description, so the platform as the plugin presents it is not limited to recurring sales. That wording appears in the description of the plugin's component named `subbly`.